**A status panel that stays blank until reasoning is over**

After an upgrade to Claude Sonnet 5.6, a panel meant to display reasoning as it unfolds may sit empty and then fill in late. The same wait can cause timeouts in LiteLLM or another client that holds out for text, so those setups need protection while the model thinks. For the panel, switch to a different progress indicator or adopt thinking titles, which are in beta. The cause is the timing of thinking summaries: Claude Sonnet 5.6 delivers each one after the reasoning ends.